A reliability engineer has the address of his maintenance vendor's MCP server and asks exactly which menus to click to add it to Claude. The custom-connector skill in Claude for Manufacturing tells Claude not to make up that answer. Its setup steps come from the "Vendor-published MCP" table in `reference/known-systems.md`, and how a plant registers a vendor's MCP address with Claude is not written there. Claude is therefore told to offer no menu path and not to say "ask your admin to enable it." Instead it gives the address and what that address needs, and it says that registering it as a custom connector in Claude is done by whoever manages connectors for the plant's Claude account. The engineer's next move is to find that person and hand over the address and its requirements.